The user ID `user_01WxYzAbCdEfGhJkMnPqRsTu` appears inside a nested object in the Claude API's example response for `GET /v1/organizations/invites/{invite_id}`, the Get Invite endpoint. It is stored under the key `user_id`, next to `"type": "user_actor"`. That inner `type` is separate from the invite's own top-level `"type": "invite"`. The field of the organization invite that contains this nested object is `created_by`.